`organization_id` is an optional query parameter of List Plugin Shares (`GET /v1/organizations/plugins/{plugin_id}/shares`) in the Claude API's Plugins API for Claude Enterprise organizations. A `read:org_audit` or `read:compliance_org_data` key created for all of a parent organization's linked organizations can use it to read a child organization instead of the one the key was created in. The value is the child's UUID or its `org_`-prefixed ID. Any other format returns 400. An organization that is not a child of the key's parent, or where the Plugins API is not available, returns 404.